The `quickdesign` skill suppresses the layered music bed and burned subtitles with a minimal directive. Claude adds two short lines to the video prompt and nothing more:

```
No music score.
No subtitles or on-screen text.
```

The skill advises against listing ambient sounds to keep, such as "street noise, café chatter, espresso machine". Its reason is that Seedance 2.0 produces natural ambient audio on its own, and over-prescribing makes the audio feel scripted.